**Why a law school clinic keeps a client communications log**

Law school clinics are places where law students, supervised by clinical professors, give free legal services to people who cannot afford representation. Anthropic's GitHub repository anthropics/claude-for-legal contains a plugin for them, legal-clinic (Claude for Law School Clinics). One of its skills, /client-comms-log, records calls, emails, texts, letters, in-person meetings and voicemails. Each case has its own append-only record, meaning entries are added and earlier ones are left unchanged. Every entry is dated and gives the direction, the medium, a summary and action items.

The skill states four reasons for keeping such a log: malpractice defense, continuity at handoff, supervision visibility and file retention.

*Malpractice defense.* A client may later claim "no one ever told me [X]," and the skill's position is that a dated entry showing otherwise is the answer. It notes that clinical professors carry professional liability on student work and that contemporaneous records, written at the time of the contact, protect them.

*Continuity at handoff.* When the next semester's student takes over a case, that student reads the log and does not put to the client questions that have already been answered.

*Supervision visibility.* Some problems appear only when contacts are seen together. The skill's example is five unreturned voicemails over six weeks, which it calls a pattern. The log exposes patterns of this kind that individual students might not flag on their own.

*File retention.* According to the skill, law school clinics have obligations to maintain complete client files, and communication history is part of a complete file.